**Account-level and project-level retention on Bedrock**

Amazon Bedrock data retention, once turned on, applies across an AWS account in each region where it was set. A project can hold a setting of its own as well. For an account that has not been confirmed for zero data retention, an existing "on" setting also covers Claude Opus 5.6: the model's prompts and responses are retained, even if retention was originally enabled for another purpose, such as using Claude Fable.